`chat_cowork_unified_metrics.sessions.multi_edit_tool_count` is the same measure as `cowork_metrics.multi_edit_tool_count`, applied to activity while Chat and Cowork unified (Cowork's features inside claude.ai chat) was on. In List User Activity (`GET /v1/organizations/analytics/users`, Claude Enterprise plan, `read:analytics` scope), expect it to be 0 whenever it is not null. Claude no longer has a multi-edit tool. Each edit is now a separate Edit tool call, counted in `edit_tool_count` and `file_edit_count`.